**Worked example: reading two Get Skill Usage rows**

An administrator on a Claude Enterprise plan calls `GET /v1/organizations/analytics/skills` in the Claude API for a single `date`, using a key with the `read:analytics` scope. Two rows follow, trimmed and with illustrative values.

```json
[
  {
    "skill_display_name": "quarterly-report",
    "office_metrics": {
      "excel": {"distinct_session_skill_used_count": 9},
      "outlook": {"distinct_session_skill_used_count": 0},
      "powerpoint": {"distinct_session_skill_used_count": 4},
      "word": {"distinct_session_skill_used_count": 0}
    },
    "chat_cowork_unified_metrics": {
      "chat": {"distinct_conversation_skill_used_count": 6},
      "sessions": {"distinct_session_skill_used_count": 2}
    }
  },
  {"skill_display_name": "Unknown skill"}
]
```

In the first row, `office_metrics` gives that day's Office Agent activity for the skill across Excel, Outlook, PowerPoint and Word. The skill was used in nine Excel sessions and four PowerPoint sessions. The zero for Word means no explicit activation there, not that the skill was unavailable. Only an invocation by the model, or by the user through the skill's slash command, that reads the instructions into context is counted. Installed or listed skills are excluded, as is content that was preloaded, hook-injected or read as a plain file.

The unified figures cover activity recorded while members had Chat and Cowork unified (Cowork's features inside claude.ai chat) turned on. The 6 is the same measure as `chat_metrics.distinct_conversation_skill_used_count`, and the 2 is the same measure as `cowork_metrics.distinct_session_skill_used_count`. In date-range mode both would be approximate, with typical error under 2%, and either is null where a distinct count cannot be computed.

The label `quarterly-report` does not reveal whether the skill came from a plugin, because plugin skill names are displayed without their 'plugin:' prefix. The second row is the literal 'unknown' bucket, and 'Unknown skill' is its fixed label.